A data governance lead at a publishing company keeps evaluation records in Collibra. She wants to know whether an AI assistant connected to the platform has any means to start a new one, revise it, or look one up.

The Collibra plugin in the Claude marketplace lists tools for assessments. The plugin is built on Collibra's MCP server, which connects AI assistants to an organization's enterprise data intelligence platform. Its tool list contains three assessment tools: `create_assessment`, `edit_assessment` and `get_assessment`. Their names match the three actions she asked about, which are creating, editing and retrieving. They appear alongside the server's tools for assets, lineage, data classifications and data contracts. To bring these tools to Claude, she uses the "Add to Claude" link on the Collibra listing.